**Retrying a failed cluster job without repeating it**

A GPU step that ended in `OOMKilled`, `DeadlineExceeded` or a non-zero exit code is not to be resubmitted unchanged. Before trying again, the Claude Code session checks that status reason and the last lines of the log, and gives a one-line account of the problem and of the change it will make. Only after that does the job go back to the scheduler. Binder Gauntlet, Anthropic's binder design guide in the anthropics/life-sciences repository, names this cluster rule "On failure, change something."